`templates/RULEBOOK.md` is a file in the Claude Code Migration Kit, the GitHub repository anthropics/code-migration-kit-with-claude-code, which collects prompts, templates and scripts for large-scale language migrations with Claude Code. The file is a template for a "Translation Rulebook" from a source language to a target language. It opens with a meta-rule: "if two agents could answer a question differently, the answer goes in this file." Every implementer, reviewer and fixer reads the whole document before touching code.